**The status label in my app flickers to blank between Claude's thinking titles, and I'm not sure whether to concatenate the chunks. What am I doing wrong?**

You are probably rendering empty events. With thinking titles (the Messages API beta `thinking-display-titles-2026-12-01`, which streams status lines while Claude thinks), some events have an empty `thinking` string, and those should be skipped.

Concatenation isn't needed for a label. One title comes as one `thinking_delta` inside a `content_block_delta` event, with a newline at the end:

```sse
event: content_block_delta
data: {"type":"content_block_delta","index":0,"delta":{"type":"thinking_delta","thinking":"Outlining the bulk copy and change capture step.\n"}}

event: content_block_delta
data: {"type":"content_block_delta","index":0,"delta":{"type":"thinking_delta","thinking":""}}
```

Display the most recent title. In this sample, show the first event and ignore the second.